“No Claude Platform organization was found for this account” is a Verification Portal message that can appear after you click **Refresh** on a linked cloud account, which is an AWS account, Google Cloud project, or Azure subscription linked in the portal. It means that the refresh didn't link a Claude Platform organization. If the organization was created recently, let a few minutes pass and then click **Refresh** once more.